**Q: Whiteboards in Claude Meetings: how does the Claude Code team use them?**

When the team joins a call with Claude in Claude Meetings (beta), it asks Claude to start a whiteboard so it can visualize the discussion and track its collective thoughts. Kevin Martin's article "How the Claude Code team uses Artifacts" (December 16, 2026) files this among ephemeral artifacts, the short-lived and unmaintained kind, alongside a catch-all artifact the team used for event feedback. The whiteboard often becomes raw input for another working session, and the team discards it once it has been processed.